Returning from a week off, a team lead cannot remember which part of her warehouse system is due for rewriting next. She can run the Code Modernization plugin's `modernize-transform` command with only the system name, since the module and target stack arguments are optional.

When either one is empty, the command tells Claude to read `analysis/$system/MODERNIZATION_BRIEF.md`, the brief that lays out the phases of the work. Claude takes the target stack named there. For the module, it finds the earliest phase whose `Command:` is `transform` and picks the first module that has no `modernized/$system/<module>/TRANSFORMATION_NOTES.md` yet. If there is no brief at all, the target comes from `INTENT.md`. Claude is also told to say which it picked, so the team lead can see the choice that was made for her.